For real estate market intelligence inside Claude, the Claude marketplace on claude.com carries a plugin whose tagline reads "Real estate market intelligence from Yardi Matrix." That plugin is named Yardi Matrix. Someone who wants to use it with Claude can follow the "Add to Claude" link on its marketplace page, which opens in a new tab.